**If we ignore a bad-faith DMCA takedown, have we given up on going after the sender?**

Not necessarily. Option D in respond mode of the takedown skill in Anthropic's claude-for-legal ip-legal plugin is to ignore the notice, let the takedown stand, and raise the matter elsewhere. The skill suggests it when the harm is small, you don't want the federal-jurisdiction admission that comes with a counter-notice, and you would rather deal with the sender separately. Your content stays down. If the takedown itself was made in bad faith, you may have a §512(f) misrepresentation claim to assert on your own schedule, though the skill cautions that such a claim is "its own fight."